# Stress-testing a migration rulebook before the fan-out

Anthropic's Claude Code Migration Kit, published in the GitHub repository anthropics/code-migration-kit-with-claude-code, collects prompts, templates and scripts for large language migrations with Claude Code. Its file `prompts/03-stress-test.md`, titled "Stress-test the rules", belongs to Step 2 of a migration. It is used once the rulebook, the inventory and the dependency map have been signed off, and it needs a committed RULEBOOK.md and inventory.

The rulebook is the set of rules that translating agents follow, and at this point it has never met real code. The fan-out is the next step, the full translation. Before any fan-out, the prompt has Claude use a workflow to try the rulebook on a few real files, a count given by the placeholder `[3]`. None of the translated code ships. Rule changes are the only output that survives.

Two tests run in parallel. The bakeoff translates the files twice, once by the rules and once natively, and both versions are thrown away afterward. The prompt defends that cost with a past result: Run 1's bakeoff turned up a bug where both versions were wrong, one that would have replicated across the entire fan-out. The pilot run puts the same files through the production pipeline exactly as the fan-out will use it, with one implementer, two adversarial reviewers and one fixer, using the same prompts. The reviewers also ask whether the implementer followed the rulebook, and they cite the section for every deviation. A correct translation produced by quietly ignoring the rules counts as a failed pilot, since the fan-out depends on obedience.

The prompt is valid only for structure-preserving migrations, which keep the architecture and data structures and change the language. In a redesign, the bakeoff measures the redesign and says nothing about the rules.